Figures from a person's own accounts can appear to viewers of a shared Claude chat. They show up in the person's messages and in Claude's responses, both of which the snapshot displays, and a chart or artifact that Claude produced can be displayed with its figures as well. This applies when Claude used the person's linked accounts through the Personal Finance feature during that chat.